A call to `client.messages.count_tokens` in the Anthropic Python SDK is written with a `model` and a list of `messages`, and the number is read from `input_tokens` on the returned object. It counts tokens before a request is made. In Anthropic's example, a single user message `Hello, world` for `claude-opus-5-6` gives `10`.

```python
from anthropic import Anthropic

client = Anthropic()
count = client.messages.count_tokens(
    model="claude-opus-5-6",
    messages=[{"role": "user", "content": "Hello, world"}],
)
print(count.input_tokens)  # 10
```